Priyanka administers Claude Code for an engineering group of forty people. Her team is debugging caching behavior with a particular provider, and she has been messaging each developer to ask them to export an environment variable by hand. Several have forgotten, so the results are inconsistent.

Claude Code's managed settings solve this. Prompt caching is the mechanism by which the API reuses the part of a request it already processed. To switch it off for an entire organization, an administrator sets the `DISABLE_PROMPT_CACHING` environment variable to `"1"` in the `env` block of managed settings. That variable covers all models.

Priyanka should treat this as a debugging step. Caching makes Claude Code faster and more cost-efficient, and without it the API reprocesses the full conversation history on every turn.